Oskar is writing a strict parser for his company's inventory of Plugin collections. For any field with a published list of values, his code rejects the whole record when it meets a string outside that list.

That design is too rigid for List Plugin Marketplaces, `GET /v1/organizations/plugin_marketplaces` in the Claude API's Plugins API, which lists the marketplaces Plugins live in. For three fields, a value the API does not yet name is returned as stored:

- `default_installation_preference`: `required`, `auto_install`, `available`, `not_available`.
- `source`: `manual`, `github`, `gitlab`, `public_git`, `directory`.
- `sync_status`: `success`, `in_progress`, `failed_content`, `failed_transient`, `failed_auth`, `failed_limits`.

A response can therefore contain other strings, and Oskar's parser should keep them through a fallback case. `default_installation_preference` and `sync_status` can also be null. The Plugins API is available only to Claude Enterprise organizations without HIPAA readiness enabled.